**Our CI pipeline makes a fresh Claude Managed Agents agent per build so the prompt is always current. Seems clean to me. Downsides?**

You accumulate orphaned agents and pay the create latency for nothing. `agents.create()` is a setup step: call it once, store the returned `agent_id`, and have each build load that ID and call `sessions.create()`.

Keeping the prompt current is what updates are for. `POST /v1/agents/{id}` modifies the existing agent, and an update that changes it creates a new version. Builds that pass the ID as a string get the latest version, while builds that must be reproducible can pin one with `{type: "agent", id, version}`.

If the agent is managed with `ant apply`, edit its file and re-run that command instead, because an update made outside the files makes the next `ant apply` refuse to run.